Two designers at a news site disagree about the subscribe button. One wants it at the top of each article and the other at the bottom. Their editor asks how to settle the matter and how many readers it will take.

For comparing specific design choices, the user-research skill in Anthropic's Design plugin, published in the knowledge-work-plugins repository, recommends A/B testing. The two button placements are such a pair of choices. The skill gives the method a time of 1-4 weeks.

The editor's second question has no fixed answer. For its other five methods the skill states a number of participants, such as 5-8 for usability testing or 100+ for surveys. For A/B testing it lists the sample size as "Statistical significance", so the sample is as large as significance requires. The team should budget one to four weeks and size the test by that criterion.